Running a small appointment-booking service, Olivia wants her "Email us" and "Call us" buttons inside Claude to be treated as trusted, so she plans to add `mailto` and `tel` to her connector's Connectors Directory listing.

Both entries would be rejected. The **Allowed link URIs** field lets a directory connector's MCP App open `ui/open-link` destinations without Claude's confirmation modal, but a custom-scheme entry there has to name a scheme that the developer's own application registers and owns. Generic, browser-internal and platform-reserved schemes are turned down. That group includes `http`, `https`, `file`, `data`, `javascript`, `blob`, `mailto`, `tel`, `sms`, `intent`, `android-app`, browser-extension schemes, and Windows shell schemes such as `search-ms` and `shell`. Olivia can list a scheme her own booking app registers, in the form `example-app`, or an HTTPS origin such as `https://example.com` for her contact page.